Priya, a junior developer at an events agency, is starting a meeting app that rearranges the video and wants to know what the first lines of code should declare.

The immersive-mode quick start in the Zoom plugin (Anthropic's `knowledge-work-plugins` repository) begins by importing `zoomSdk` from `@zoom/appssdk` and calling `zoomSdk.config()` with `version: '0.16'` and a list of capabilities. Eight of them start and stop the Layers API rendering context or draw and clear participants, images and the webview. The rest cover the running context, participants, messaging, invitations and the rendered app opening.

```javascript
import zoomSdk from '@zoom/appssdk';

await zoomSdk.config({
  capabilities: [
    'getRunningContext',
    'runRenderingContext', 'closeRenderingContext',
    'drawParticipant', 'clearParticipant',
    'drawImage', 'clearImage',
    'drawWebView', 'clearWebView',
    'getMeetingParticipants', 'onParticipantChange',
    'postMessage', 'onMessage',
    'sendAppInvitationToAllParticipants',
    'onRenderedAppOpened'
  ],
  version: '0.16'
});
```

In the quick start this is step one, ahead of starting immersive mode.